**What the old build checks still cover**

While adopting Claude Code's security tools, a platform administrator named Joyce is tidying her team's continuous integration (CI) pipeline. She sees a static analysis step and a dependency scanner and wonders what role they still play.

In the defense-in-depth stack that includes the Claude Security plugin, those existing scanners form the CI layer. They cover three things: language-specific rules, supply-chain checks, and policy enforcement. Claude's tools occupy other stages. The security guidance plugin works in session, the Claude Security plugin does deep multi-agent scans on demand or on pull requests, Code Review (Team and Enterprise plans) reviews pull requests, and the managed Claude Security product (Enterprise plan) monitors connected repositories.

Joyce should leave both steps in the pipeline and run the Claude Security plugin alongside them, since the plugin doesn't replace those scanners.